A research preview MCP tunnel in claude.ai, under Claude Enterprise, continues to work while its migration is planned. Four checks come before any migration steps: whether the organization has access to MCP tunnels, whether a Tunnels API key was used to install the tunnel, whether the organization's IP allowlist covers the install, and whether the tunnel has a Beta token.